**Q: What's the command to shut down my Claude Platform MCP tunnel stack? I assumed it's identical whether I'm retiring it or reacting to a breach.**

On Helm it is identical, but on Docker Compose it differs. For MCP tunnels on Claude Platform (research preview), a Helm deployment is stopped the same way in both cases:

```bash
helm uninstall mcp-tunnel -n mcp-tunnel
```

With Docker Compose, a planned teardown uses the plain command:

```bash
docker compose down
```

When you suspect that the tunnel token, TLS keys or proxy host has been compromised, add a timeout of zero:

```bash
docker compose down --timeout 0
```

Stopping the stack is only the first step in both procedures. Each one also requires archiving the tunnel afterward.